# How to Connect MCPs After Customizing a Plugin (Phase 4)

In the cowork-plugin-customizer skill from Anthropic's knowledge-work-plugins repository, Phase 4 is called Search for Useful MCPs. It begins once the customization items are resolved, and its purpose is to connect MCPs for every tool that was identified or changed along the way. These are the steps the skill gives Claude for each such tool.

**Step 1: search the registry.** Use category keywords taken from `references/mcp-servers.md`, or search for the tool's own name if it is already known.

```
search_mcp_registry(keywords=[...])
```

**Step 2: suggest the connector if it is unconnected.** The user then completes the authentication.

```
suggest_connectors(directoryUuids=["chosen-uuid"])
```

**Step 3: update the plugin's MCP config file.** Look in `plugin.json` first, since it may name a custom location. If it does not, the file is `.mcp.json` at the plugin root.

**Step 4: hold the results.** The skill tells Claude not to present MCPs one at a time during this phase. All results are collected and shown together in the summary at the end of the customization.

Three supporting files come with the skill. `references/mcp-servers.md` matters most for this phase, because it holds the MCP discovery workflow, the mapping from categories to keywords, and config file locations. `examples/customized-mcp.json` is an example of a fully configured `.mcp.json`. The third, `references/search-strategies.md`, serves the earlier context-gathering phase with query patterns for finding tool names and organization values in knowledge MCPs, meaning the company's chat, document and email connections.